An invalid or expired token, or mismatched session fields, is what to suspect when a Zoom Video SDK app on Linux fails to join immediately. If media state gets stuck, the candidates are an issue with listener binding or order and a permission or device problem. Behavior that turns inconsistent following an update suggests that the wrapper and native SDK versions do not match. These pairings form step 7, the fast decision tree, of the Video SDK Linux preflight runbook in the partner-built Zoom plugin of Anthropic's knowledge-work-plugins repository.